**Is one final check at the end enough for a Claude agent?**

*I've always verified only the finished output of my agents. Do I really need to check more often than that?*

Yes, more often. The rule for building Claude agents is that every action an agent takes should be followed by some form of verification or inspection, to confirm that the desired outcome was achieved. A single check at the end doesn't meet that rule. The form of the check depends on the action. Computer use tools return a screenshot automatically after each action, while an agent that posts videos to social media might confirm that the post succeeded. Observing results in this way is called environment inspection.